**Free up space and Cowork project threads**

**Free up space** in Claude Desktop's Settings deletes Cowork project threads. In most cases it first keeps their files with the project, and it leaves a thread alone if the files can't be kept just then. It doesn't say whether some files were left out. While the project coordinator is off or can't run, for example because the organization has turned projects off, it deletes the files with the thread. Copy needed files first. Threads come from deployments with the organization's own model provider and the project coordinator turned on.